**Worked example: resolving Claude Tag settings for a Slack workspace**

Suppose an organization reads a connected workspace through the Anthropic Terraform provider's `anthropic_beta_claude_tag_slack_workspace` data source with `include_inherited = true`, which asks for the settings that apply there. Two settings levels are involved in this hypothetical case: the organization's Slack defaults and the workspace itself.

The Slack defaults turn Claude on, name an environment whose identifier starts with `env_`, set the guest policy to `restrict`, and give some instructions. The workspace names a self-hosted runner pool, whose identifier starts with `ccpool_`, and gives instructions of its own. It sets nothing else.

- **`settings.enabled`** is true. The nearest level that sets a value decides whether Claude is on, and only the defaults set it.
- **`settings.environment_id`** is the `ccpool_` identifier. The attribute holds either the environment Claude's sessions run in or a runner pool, and the workspace is the nearest level that sets it.
- **`settings.guest_policy`** is `restrict`, taken from the defaults under the same nearest-level rule. This setting covers what Claude does in a channel while a Slack guest is in it. Its other nested attributes are `allow` and `channel_only`.
- **`settings.instructions`** contains both texts. Instructions add up instead of overriding each other, and the text of every level that sets them is joined broadest first, so the defaults' text precedes the workspace's.

The nearest-level rule also decides `settings.model`.